**Q: My project's `sandbox.excludedCommands` entries seem to do nothing in Claude Code anymore. Why?**

A stricter sandbox policy may be in force. Claude Code 2.1.282 changed `sandbox.excludedCommands` so that entries from project settings and local settings are ignored in either of two cases:

- Managed settings or the `--settings` flag set `allowUnsandboxedCommands: false`.
- Managed settings set `allowManagedDomainsOnly: true`.

The two triggers differ in where they can come from. The first counts whether it comes from managed settings or from `--settings`, while the second is listed only for managed settings. Check those places for either value. If one is set, your project and local exclusions are ignored, as the 2.1.282 change intends.